"stop_sequence" is the stop reason reported by Claude on Amazon Bedrock when the model encountered a stop sequence that the developer provided. Like "tool_use", "end_turn" and "max_tokens", it is a value of the stop reason that accompanies every response and explains why generation ended. A Python application reads it through `response["stopReason"]`.